Before paying for a new roof, a homeowner reads a tidy, confident answer from Claude and feels ready to sign. Nothing in the wording prompts him to ask what the answer assumed. The discernment-nudge skill, a set of instructions for Claude in Anthropic's anthropics/skills repository, gives this as its reason for existing. People often take an AI answer at face value, it says, especially when the answer is confidently written and well-structured. The skill calls that usually fine. For answers a user will act on, by spending money, making a health decision, citing a claim or committing to a plan, a small moment of reflection can catch a bad assumption or missing context before it matters. The skill adds that moment through 2-3 follow-up questions at the end, gently and without getting in the way of the answer.